The link-review command in anthropics/claude-cookbooks (`.claude/commands/link-review.md`) sets a report format for Claude: a clear summary with three categories. The ✅ mark is for valid and well-formed links. The ⚠️ mark is for links that might need attention, with HTTP instead of HTTPS given as the example. The ❌ mark is for broken or problematic links that must be fixed. If all links look good, the command asks for only a brief confirmation.